The federation environment variables are tier four of five in the Anthropic SDK's credential precedence for the Claude API. They configure Workload Identity Federation, which authenticates with short-lived tokens. The order is:

1. Constructor arguments
2. `ANTHROPIC_API_KEY` / `ANTHROPIC_AUTH_TOKEN`
3. An explicit `ANTHROPIC_PROFILE`
4. The federation environment variables
5. The implicit active profile

The first source that yields a credential wins.